Retesting a repaired Amazon S3 bucket and renaming it take different paths in customer-owned storage setup for Enterprise Frontier Safeguards (in beta). For a retest, use **Test again** in the open dialog; once the dialog is closed, the route is **Finish setup** under **Storage destinations**, followed by **Test setup**. Tell your Anthropic account team if failure persists. Renaming can't happen along that route, since resuming preserves the bucket name and AWS account entered earlier. To supply a different bucket name, restart with **Connect storage**.